Working with solution articles from a Claude conversation involves four tools: `createSolutionArticle`, `updateSolutionArticle`, `fetchSolutionArticles` and `fetchSolutionArticleSearch`. Solution categories have two more, the plural `fetchSolutionCategories` and the singular `fetchSolutionCategory`. All six appear in the tool list of the Freshservice plugin, an IT service management plugin in the Claude marketplace on claude.com.